**Q: I thought Claude Code agent view only links a session to a pull request if the session created it or checked it out. Mine just left a comment. Would that get linked?**

It would on v2.1.205 and later. Claude Code v2.1.205 widened pull request linking in agent view, the research-preview screen for background sessions opened with `claude agents`. Sessions that edit, comment on, close, or mark a pull request ready with `gh` began to be linked to it, not only sessions that create or check one out.

The release covered two further cases. A push began linking a pull request even when the local branch name doesn't match, and a pull request whose creating command's output exceeded the inline limit was linked too.